Facing an open-chromatin matrix with a very large number of peaks, a bioinformatics engineer needs to know which ones a joint RNA and ATAC model will see. The `analyze_multiome` function in the MultiVI reference of the bio-research plugin's scvi-tools skill handles the ATAC side like this:

```python
sc.pp.filter_genes(adata_atac, min_cells=10)
adata_atac.X = (adata_atac.X > 0).astype(np.float32)

if adata_atac.n_vars > n_top_peaks:
    peak_acc = np.array(adata_atac.X.sum(axis=0)).flatten()
    top_idx = np.argsort(peak_acc)[-n_top_peaks:]
    adata_atac = adata_atac[:, top_idx].copy()

adata_atac.layers["counts"] = adata_atac.X.copy()
```

Peaks are filtered with a ten-cell minimum, and accessibility is binarized so that any value above zero becomes 1. Trimming happens only when the peak count exceeds `n_top_peaks`, 50,000 by default; then `np.argsort` keeps the peaks with the highest summed accessibility across cells. The binarized result goes into `layers["counts"]`.